Server tools such as web search affect how often the Claude Messages API compacts. With threshold compaction (beta header `compact-2026-01-12`), which summarizes older context once input tokens reach a trigger, the trigger is checked at the start of each sampling iteration when server tools are used. A single request might therefore be compacted several times, depending on the threshold and the amount of output generated.